To let its bot check sailing times, an island ferry operator's developer asked `claude-sonnet-5-6` to print `LOOKUP: route` as plain text, then matched that line with a regular expression. He assumed that function calling would not survive the trip through the OpenAI Python SDK.

It does. With OpenAI SDK compatibility, Anthropic's layer for testing the Claude API from an OpenAI SDK, Claude's tool calls are returned in `choices[].message.tool_calls`, which is fully supported. He declares the timetable lookup in `tools`, where each function's `name`, `description` and `parameters` are fully supported, and reads `response.choices[0].message.tool_calls`. The lookup result goes back as a `tool` role message with `content` and `tool_call_id`.

Two limits apply. A function's `strict` field is ignored; strict schema validation needs structured outputs in the native Claude API. On some models, forcing a call with `tool_choice` set to `"required"` or a named function returns a 400 error, so use `"auto"` there.